**Q: I did the short setup of the corporate-legal plugin, and my board minutes draft doesn't look like ours at all. I'm guessing that's because it's running on defaults?**

That is the likely cause. When the quick start of the cold-start-interview skill finishes, Anthropic's corporate-legal plugin has Claude tell you that it used "sensible defaults" for three things: materiality thresholds, disclosure schedule format and board-minutes format. The same closing message says: "When a skill's output feels off, that's usually a default you should tune — it'll tell you which." Board-minutes format is on that list, so a minutes draft that doesn't match your house style usually points to a setting you haven't yet replaced with your own.